An infrastructure engineer copies dashboard addresses from an old spreadsheet into a Claude Code mod. Some of them show up clickable in the VS Code extension and some appear as plain words, though all of them start with `https:`.

In the Desktop app and VS Code, a mod's `Link` element needs an `href` spelled exactly as JavaScript's `new URL(href).href` would return it. A missing `/` after the host is the only tolerated difference. This rule turns a link into plain text in three typical cases:

- The host is in uppercase, as in `https://DASH.example.com/`.
- The address contains a space.
- An `https:` URL includes `:443`, as in `https://dash.example.com:443/`.

The engineer rewrites those entries with lowercase hosts, without spaces, and without the `:443`. The `href` also has to be `https:` or `http://localhost` and free of any `@`. In the terminal, none of these checks apply.